**Q: We want an internal tool with its own backend. Since Claude Code can publish pages to claude.ai, can we just host the whole thing as an artifact?**

That isn't the right use. When an internal tool needs a backend, deploy it on your own infrastructure instead of publishing it as an artifact. A Claude Code artifact is a live, interactive web page published from your session to a private URL on claude.ai, and there are constraints on what that page can load. It suits output such as an annotated diff, a dashboard of data the session pulled, or a status board that pulls fresh data through MCP connectors when opened.